While Westlaw Deep Research runs, the user is meant to hear about the legal research and not the mechanics of tracking it. Polling, status checks, tool calls and their budgets, internal limits, conversation IDs and the `percent_complete` field are all to go unmentioned, along with any other implementation detail. A pause before completion gets no explanation, and the user is told that work continues and a report will be completed soon. These are Claude's instructions under the CoCounsel Legal plugin's `cocounsel-legal:deep-research` skill.